**Q: Since the browser in Cowork is separate from mine, malicious web pages can't really affect Claude there, can they?**

They can. Anthropic says that Claude Cowork's built-in browser carries the same prompt injection risks as any AI agent that acts in a browser. Prompt injection is when instructions hidden in a page try to redirect Claude. The separation from your own browser means, according to Anthropic, that Claude never sees your tabs, bookmarks, or passwords, but Claude still reads the pages it visits. The built-in browser has safeguards, which Anthropic says meaningfully reduce the risk but can't eliminate it, so it recommends starting on sites you trust.